**If I release a Claude Tag channel from Terraform, can I simply delete its Bundle resources?**

I already gave the Slack channel a `removed` block with `destroy = false`, so I assumed its Bundle attachments were covered too and I could clear those blocks out.

**Answer:** They need their own treatment. In Anthropic's Terraform provider, each `anthropic_beta_claude_tag_bundle_target` resource attaches a Claude Tag Bundle, and destroying it detaches that Bundle. To keep the attachments, replace every such resource for the channel with its own `removed` block. For one named `incidents`:

```hcl
removed {
  from = anthropic_beta_claude_tag_bundle_target.incidents

  lifecycle {
    destroy = false
  }
}
```

Put these in place before you run `terraform apply`. The underlying Claude Tag API is in beta and open to Claude Enterprise organizations only.